**Q: I'm calling Claude from Python and figured I'd hand my prompt to `messages` as a plain string, like "Hello, Claude". Is that the right format?**

The shape is a little more structured than that. In the Anthropic SDK for Python, the `messages` argument of `client.messages.create()` is a list of dictionaries. Each dictionary has a `role` key, which says who is speaking, and a `content` key, which holds what is said. Your prompt text belongs under `content`, with `role` set to `"user"`:

```python
from anthropic import Anthropic

client = Anthropic()

message = client.messages.create(
    max_tokens=1024,
    messages=[{"role": "user", "content": "Hello, Claude"}],
    model="claude-opus-5-6",
)
print(message.content)
```

Keep the square brackets even when you send a single message, since the argument is a list with one dictionary in it.